**PubMed is medical data, so could Claude end up pulling patient records through the connector? And what happens to my searches?**

No patient records are reachable this way. Claude's PubMed connector accesses only publicly available research articles, and neither personal health information nor patient data is accessible through it. What Claude retrieves is published literature from official NCBI sources, such as an article's abstract, its authors, or its full text when the paper is in PubMed Central.

As for your searches, the queries are used only to retrieve relevant articles.